Unit price falls with volume because setup cost is spread over more parts, and quantity breaks are where that shows. Collapsing breaks of 100, 500 and 1000 pieces into one average would remove the very thing the `quote-build` skill is there to calculate. The claude-for-manufacturing plugin's intake form contract therefore forbids averaging a range or a set of price breaks and keeps each one as its own entry:

```yaml
quantities:
  - qty: 100
    uom: each
  - qty: 500
    uom: each
  - qty: 1000
    uom: each
```

These `qty` and `uom` objects make up a line item's `quantities` list.